A backend developer limited his API-style instructions to certain files, but Claude edits those files and the instructions never kick in. He had set the `paths` field in a Claude Code skill, a `SKILL.md` file of instructions for Claude.

When a skill with `paths` doesn't activate, he should check that its patterns are relative to his primary working directory, and that the files Claude reads, edits, or writes are inside that directory.

Claude's current directory is the one to check against instead in three cases:

- A subagent from the Agent tool or from a workflow works on the files.
- He is outside a Git repository.
- Claude ran `cd` into a directory he added outside the primary one, or into a nested repository or worktree.

His project isn't in Git, so he compares his patterns with Claude's current directory.